**Creating a demo's agent and environment from files**

A product manager is letting Claude set up the `docker-memory/` demo from the self-hosted sandbox examples in anthropics/claude-quickstarts. She would like to see what will be created before anything is.

The `ant apply` command builds Managed Agents resources from files in the demo's directory: `agents/*.md`, `environments/*.yaml` and `memory_stores/*.yaml`. Run from that directory, a dry run shows the plan, and the second command creates the resources:

```sh
ant apply --dry-run .
ant apply --yes .
```

The `--yes` flag is there because `ant apply` has a confirmation prompt and Claude has no terminal in which to answer it. Once the resources exist, their IDs are recorded in `./claude-lock.json`. The commands that create sessions later read the IDs from that file with the `jq` lines in the demo's README.